What happens to earnings per share if the premium rises from 15% to 20%, 25% or 30%, or if synergies land at $0M, $25M, $50M, $75M or $100M? One grid answers that. A second grid shows Year 1 and Year 2 results as the consideration moves from 100% cash through 75/25, 50/50 and 25/75 to 100% stock. Both accretion/dilution grids make up the sensitivity analysis, Step 5 of the merger-model skill in Anthropic's anthropics/financial-services repository.